**We have a consultant who belongs to several Claude organizations. If our Enterprise IP allowlist blocks her, does she lose the others?**

She keeps them. A Claude Enterprise IP allowlist (beta) restricts access to your organization only, so a blocked user can still sign in and work in other organizations or in a personal account. To get back into yours, she has to connect through a network on your list. The same rule applies to anyone remote: a phone on mobile data, home Wi-Fi, or a laptop that is off the VPN stays blocked until it connects through a listed network. On the web and in the desktop apps, she'll see **Your current network can't access this organization** until then.